# Large trail maps, then no prompt checks

During pre-season planning at a ski resort, staff upload a batch of big trail maps to Claude. Afterward the security developer finds that chat prompts have stopped being checked. The load balancer's log shows a run of `413` responses.

The resort uses Inference hooks, available only to Claude Enterprise organizations, with file checks (beta). Each covered upload reaches its AI security server as a file frame. A rejected frame is a webhook failure, not a deny, and HTTP `413` is a failure like any other. With failure handling set to **Allow the request**, those maps proceeded uninspected. Outside shadow mode, such failures also count toward the circuit breaker, and a trip stops prompt checks too.

The fix is to accept bodies up to 64 MiB, or to have an Owner lower **Largest file size (MB)** until file frames fit.